Falling a few months behind on the books leaves a backlog of uncategorized bank activity. A business in that position can ask Claude to go through the bank feed and assign categories, pair transactions with the invoices and bills they belong to, and reconcile accounts against bank statements. Claude does this through the QuickBooks in Claude plugin.